To allow reads inside an area that the `sandbox` option blocks with `denyRead`, an app on the Claude Agent SDK for TypeScript puts the exception in that same option, under `allowRead`. Placing it in inline `settings` stopped working with release 0.3.345, which made the SDK disregard an inline `allowRead` entry that falls within the option's `denyRead`. Apps that relied on the inline entry need to move it.